# Three failure modes in setting up a privacy practice profile

The privacy-legal plugin in Anthropic's claude-for-legal repository begins with a cold-start interview, which records how a team works in a config file named CLAUDE.md. The interview skill names three mistakes that Claude is to avoid.

The first is assuming that GDPR applies. According to the skill, lots of US-only B2B companies are told they "should probably care about GDPR". Claude's instruction is to ask a factual question instead: does the company actually have EU data subjects?

The second is letting the user skip the controller/processor question, which establishes the company's role with respect to the data it handles. When a user is unsure, the skill supplies a test to walk through: "When your customer's user data comes into your system, whose privacy policy governs it — yours or the customer's?" The same distinction appears later in `/privacy-legal:dpa-review`, the skill that reviews a data processing agreement (DPA) against the team's playbook. That skill auto-detects processor versus controller and flags where the agreement deviates from the team's positions.

The third is filling the DPA playbook, the profile's record of which terms the team will and won't agree to, with generic positions. A team that hasn't negotiated many DPAs has little settled ground to record, and the skill tells Claude to say so in the config CLAUDE.md with this marker:

```
[POSITIONS UNTESTED — this team hasn't negotiated many DPAs yet. Treat as starting points, not settled positions.]
```

Since `dpa-review` measures agreements against the playbook, the marker tells a reader of the profile that the positions being applied are provisional ones.